# Code review: LiteLLM token validation for Claude Desktop sign-in

This change makes a LiteLLM gateway validate the Microsoft Entra ID tokens that Claude Desktop sends after single sign-on. The submitted `config.yaml` fragment:

```yaml
environment_variables:
  JWT_PUBLIC_KEY_URL: https://login.microsoftonline.com/YOUR_TENANT_ID/discovery/v2.0/keys
  JWT_ISSUER: https://login.microsoftonline.com/YOUR_TENANT_ID/v2.0

general_settings:
  enable_jwt_auth: true
  litellm_jwtauth:
    user_id_jwt_field: oid
    enforce_rbac: true
```

**Blocking: `JWT_AUDIENCE` is missing.** That line is required. As written, the gateway would accept tokens issued to any application in the tenant, when it should accept only those issued for the application registered for Claude Desktop. Set it to that application's client ID:

```yaml
environment_variables:
  JWT_PUBLIC_KEY_URL: https://login.microsoftonline.com/YOUR_TENANT_ID/discovery/v2.0/keys
  JWT_AUDIENCE: YOUR_CLIENT_ID
  JWT_ISSUER: https://login.microsoftonline.com/YOUR_TENANT_ID/v2.0
```

**Check: the issuer.** `JWT_ISSUER` has to equal the `iss` claim in the token that reaches the gateway. Claude Desktop sends an ID token by default, and the `iss` of that token is the **Issuer URL** entered in the app's configuration. Compare the two values before merging.

**Question: where do user records come from?** The `general_settings` block is correct for Entra ID. With `enforce_rbac: true`, LiteLLM refuses any token that doesn't identify a user. LiteLLM also turns away users who lack a LiteLLM user record, so the rollout needs one of two plans: create each record with the user's `oid` value as its user ID (for Okta the value is `sub`), or have records created at first sign-in.

**Confirm: the environment.** This setup requires a LiteLLM Enterprise license, a database, and a master key. Please confirm that the target deployment has all three, merge the settings into the existing `config.yaml`, and replace `YOUR_TENANT_ID` and `YOUR_CLIENT_ID` with the values copied from Entra ID.